**Why input token counts in Claude Code telemetry leave out cached tokens**

A dashboard that charts only the input count from Claude Code's API events misses everything that went through the prompt cache. Claude Code splits token usage across four attributes. Tokens read from the cache go to `cache_read_tokens`, tokens used to create cache entries go to `cache_creation_tokens`, and output goes to `output_tokens`. The input that was neither read from nor written to the cache is what remains in `input_tokens`. All four belong to the `claude_code.api_request` OpenTelemetry event.